# Troubleshooting: advisor cache reads stay at zero

**Applies to:** the advisor tool (beta) on the Messages API, with `caching` set on the tool definition so that the advisor model's transcript is cached between consultations by the executor model.

**Symptom.** `cache_read_input_tokens` is 0 on `advisor_message` entries in `usage.iterations`.

**Check 1: is this the first call?** The first advisor call writes a cache entry. Reads appear on the second and later calls, each of which reuses the prior prompt and pays only for the appended segment. If your conversations make two or fewer calls, caching loses money anyway. It breaks even near three.

**Check 2: is thinking being cleared?** Context editing's `clear_thinking` with a `keep` value other than `"all"` shifts the advisor's quoted transcript each turn, and the cache misses. Advice quality doesn't suffer, but cost rises.

**Check 3: is it being cleared by default?** When thinking is on and you have not configured `clear_thinking`, the default depends on the model:

| Default | Models |
| --- | --- |
| `keep: {type: "thinking_turns", value: 1}`, which causes the misses | Opus models before Claude Opus 4.5, Sonnet models before Claude Sonnet 4.6, Haiku models through Claude Haiku 4.5 |
| All turns kept | Claude Opus 4.5 and later Opus models, Claude Sonnet 4.6 and later Sonnet models, Claude Haiku 5.5, Claude Fable and Claude Mythos models |

**Fix for checks 2 and 3.** Set `keep: "all"`.

**Check 4: are you looking at the right layer?** Executor-side caching is independent. A `cache_control` breakpoint placed after an `advisor_tool_result` block in a later request hits for `text` and `encrypted_content` results alike, since the executor always sees plaintext advice. Such a hit is reported on the executor's `message` iterations and tells you nothing about the advisor's cache.